Before Claude starts formatting a document in a client built on MCP (Model Context Protocol), three things have happened: a user chose the "format" prompt, the system collected the required argument naming the document, and the filled-in prompt went to Claude. From there Claude can call on tools for any additional data and finish the job. This sequence is the workflow for using an MCP prompt, a server-defined set of user and assistant messages.